**A group still has a feature you disabled in Claude Desktop 3P**

After an admin disables a feature on the **Capabilities** or **Connectors** page, some users may still have it, because their group's permission policy keeps it on. The fix in the Enterprise Admin Console depends on the switch. For Code and the other switches under **Allowed surfaces**, edit that group's policy, since no shortcut exists there. For the others, use the **Turn off for everyone** button beneath the switch, followed by **Save changes**.